Amara, a product manager, built a working prototype with Claude. She wants to put it in front of real users and let colleagues see each revision, but her team has nobody free to set up servers.

Netlify Enterprise covers this step. Anthropic announced it on November 4, 2026 as an addition to Claude Marketplace, where teams find partner tools and services for Claude. As Anthropic describes it, Netlify Enterprise deploys apps, sites and agents to a global edge network and provides preview URLs on every change, which gives Amara's colleagues a link for each revision.

The product helps teams take what they build with Claude from prototype to production with no infrastructure to configure. It also includes SSO (single sign-on), role-based access and audit logs. Amara can request to buy it from Netlify's listing on the marketplace.